**Model surgery in the scArches reference-mapping guide**

Model surgery is the third workflow in the scArches reference-mapping guide (`scarches_mapping.md`), part of the scvi-tools skill in Anthropic's bio-research plugin in the anthropics/knowledge-work-plugins repository. scArches stands for single-cell architecture surgery. This workflow extends an existing scVI reference model with new data and has three steps: "Freeze Reference Layers", "Prepare Combined Data" and "Surgery Approach". The last step is a choice between loading the new data into the reference model, which the guide recommends, and retraining on reference and new data combined.